**Python SDK, ticket classifier. I want a recap of what led Claude to each label, stored in my logs. What do I set, and any gotchas?**

Turn on summarized thinking in the Claude API request with `thinking: {"type": "adaptive", "display": "summarized"}`. The response can then include `thinking` blocks, content blocks holding a summary of how Claude reached the classification.

The gotcha is that Claude can skip thinking on a simple ticket, so some responses contain no such block. Filter by type and handle an empty result:

```python
message = client.messages.create(
    model="claude-haiku-5-5",
    max_tokens=2048,
    thinking={"type": "adaptive", "display": "summarized"},
    messages=[{"role": "user", "content": classification_prompt}],
)
thinking_blocks = [b for b in message.content if b.type == "thinking"]
if not thinking_blocks:
    print("No thinking block for this ticket.")
```

Here `client` is `anthropic.Anthropic()` and `classification_prompt` is your prompt string containing the ticket.